**Claude Desktop's built-in browser and local network access**

Claude Desktop includes a built-in browser, and that browser now lets the user allow a website to reach their local network. The permission is handled through a per-site setting, which means the decision is made for each site individually. Reaching the local network here covers two kinds of target: an app running on the user's own computer and a device on the user's network. Anthropic announced the capability in the Claude changelog for the Desktop surface.